Now and then a slide deck goes missing from a sales-proposal generator. The pipeline waits for the agent to stop, saves whatever files it sees, and removes the job immediately. The lost decks are always ones the agent wrote right at the end.

This is a timing gap in how the pipeline uses Claude Managed Agents (beta). An output file written at the end of a session's last turn can take a few seconds after the session goes `idle` to appear in the session's file list. Reading the list at once can miss it. Deleting the session then permanently removes the files it produced, along with its filesystem.

The pipeline should check the file list for the deck it expects and check again if it isn't there yet. After the deck is listed and downloaded, it can delete the session, which in Python is `client.beta.sessions.delete(session.id)`.